**Q: What quality bar does a slide from the Investment Banking plugin's `/one-pager` command have to meet before delivery?**

The command, in Anthropic's anthropics/financial-services repository, ends with an eight-item checklist for the one-page company profile. On content, all four quadrants must be populated with real data, no placeholder text may remain, and sources must be cited at the bottom. On formatting, the company's brand colors must be applied, every section header needs an accent bar, the financial table must be properly formatted, and there can be no text overflow or cutoff. The last item is an overall standard, which the checklist words as "Investment banking quality (GS/MS/JPM standard)".